A developer at a logistics company has a terminal login for the Claude API that handles everyday requests. She now needs that login to carry different permissions, so she edits the setting in its configuration, retries her command, and sees no change.

In Anthropic's `ant` CLI, a profile is a named, stored login, and its permissions are a set of OAuth scopes. The set is requested during login through `--scope` and then persists on the profile. `scope` is also a config key that `ant profile set` can edit, but that command leaves already-issued credentials alone. Her edit needs a fresh login under the same profile before it counts:

```sh
ant auth login --profile <name>
ant auth status
```

The second command reports what the active token carries, which lets her confirm that the new scopes arrived.